A plugin skill in Claude Code can be invoked by its bare name, without the plugin prefix, only when no other command uses that name. In non-interactive sessions, terminal-only built-in commands can't run, yet most of them still hold their names: a plugin skill called `login` doesn't get a bare `/login`. Two names are released in those sessions, so plugin skills that use them do keep the bare command. They are `help` and `feedback`.